The full viewer's Summary tab shows exactly the status table of a `/claude-api hillclimb` run, the per-round table for a Claude-powered app under eval. It adds two things that markdown lacks: the table is sortable, and the diff drawer showing a round's change is one click away. Its address is `report.html#tab=summary`. Since the content is the same, a round's chat headline is followed by a pointer to this tab instead of the pasted table whenever the full viewer is in use.